A Claude-powered agent answers questions about a bike shop's warranty terms. In several failing eval transcripts it hunts around for the e-bike battery warranty period, then guesses. The developer checks the reference material that she has been tuning and finds that the period was never written down.

The `/claude-api hillclimb` workflow, which sorts leftover failures by root cause when an eval loop stalls, calls this an artifact gap. The artifact is the thing being tuned. The tell is that the model never had the fact it needed, and the transcript shows it guessing or searching.

Of the five buckets, this is the one that the analyze, apply and run loop is built for. The right response is to keep going: add the battery warranty period to the reference material, rerun the eval, and compare scores as in any normal round.